Integrations don't all have to be in place at onboarding, because a feature that lacks its connector is meant to fall back to a manual alternative instead of failing silently. After adding a connector later, such as an IP management system or document storage, the user asks for a fresh check by re-running `/ip-legal:cold-start-interview --check-integrations`. That command invokes the cold-start-interview skill of ip-legal, the IP plugin in Anthropic's claude-for-legal GitHub repository, to re-probe integrations only.